**Q: `Ctrl+X` twice in agent view, session won't delete or comes back. Known bug?**

Claude Code v2.1.216 fixed two problems that look like this in agent view, the research-preview list of background sessions opened with `claude agents`.

The first involved a failed stop. In earlier versions, if the attempt to stop the session failed, the failure cancelled the pending delete. With v2.1.216, pressing `Ctrl+X` twice deleted the session even when the stop attempt failed.

The second involved dead workers. A deleted session whose worker process had died used to reappear on the next refresh, and v2.1.216 stopped that. If you see either symptom, check whether your Claude Code version is older than v2.1.216.